**Why are there two repository fields on a Claude Tag Bundle? I'm generating clients in Java and C#, and I expected one list with a permission flag.**

The Claude Tag API (beta, Claude Enterprise organizations only) expresses the access level through which list an entry sits in. `repositories` is the write access list, spelled `Repositories` in C# and Go. `read_only_repositories` is the read-only list, spelled `readOnlyRepositories` in Java and PHP and `ReadOnlyRepositories` in C# and Go.

You can send just one of them, with a limit: if an added entry would change access that the Bundle already grants, the API refuses the update with `400`. An entry is "added" when a current read doesn't show it in that same list. To change a repository's access level, send both lists.